Account-bound thinking blocks come from Claude Haiku 5.5, Claude Sonnet 5.5, Claude Sonnet 5.6, Claude Opus 5.6, Claude Mythos 5.2 and Claude Fable 5.2. A thinking block is reasoning from an earlier turn, and under preserved thinking these models' blocks work only in the account that produced them or in a linked one. The platform determines what counts as your account. Sent from any other account, the blocks are dropped by the Claude API without billing, and the drop doesn't fail the request.